Many employees connect to the Model Context Protocol (MCP) server that Ingrid runs for her logistics company. To save effort, she broadcasts a "browser step finished" message to every connected app whenever anyone completes a sign-in.

That shortcut breaks the rules for URL mode elicitation, the MCP feature that sends a user to an external page. The message she needs is `notifications/elicitation/complete`, and SEP-1036 (created 2025-07-22) sets three requirements for it:

- The notification MUST be sent only to the client that initiated the elicitation request.
- It MUST include the `elicitationId`, the unique identifier established in the original `elicitation/create` request.
- Clients MUST ignore notifications that reference unknown or already-completed IDs.

Ingrid therefore replaces the broadcast with one notification to the originating client, carrying the matching ID. These rules describe the design as accepted in the Final proposal, and the current MCP specification governs any later changes.